# Code review: a smoke-test script for session-only Claude Code plugins

A teammate submitted a script that loads two preview plugins from URLs and then checks that Claude Code sees them.

```bash
claude --plugin-url https://example.com/a.zip --plugin-url https://example.com/b.zip
claude plugin list
```

**Line 1 is correct.** `--plugin-url` fetches a plugin `.zip` archive and loads it for one session, which makes it a session-only plugin. Repeating the flag is valid. One quoted value with space-separated URLs is an equally valid form.

**Line 2 will not show the plugins.** `claude plugin list` reports a session-only plugin only when the flag that loads it is placed ahead of the subcommand. Suggested change:

```bash
claude --plugin-url "https://example.com/a.zip https://example.com/b.zip" plugin list --json
```

In the JSON output, check for a `scope` of `session`. In the plain output, each plugin is listed as `<name>@inline` under a heading that begins `Session-only plugins`.

**Name collisions affect which copy gets tested.** If the machine has an installed plugin with the same name, Claude Code normally skips it and loads the session-only copy for that session. The result reverses when someone has run `claude plugin disable <name>@inline`, or when managed settings lock that plugin name. In those cases the installed copy loads.

**The script should handle exit code `1`.** Where an administrator has applied the managed `disableSideloadFlags` setting, Claude Code rejects `--plugin-url`, prints that the flag is disabled by the organization's managed settings, and exits without starting. Switching to `--plugin-dir` or to folders in `CLAUDE_CODE_PLUGIN_DIRS` is no workaround, because the setting rejects those too.